Basic Money is a plugin listed in the Claude marketplace, at claude.com/marketplace/plugins/basic-money. According to its listing, it takes financial statements of three kinds, from banks, from cards and from brokerages, and converts them into spreadsheets. The listing adds that each one is checked to add up. Its full description reads: "Bank, card and brokerage statements to spreadsheets, each one checked to add up."